**Q: As a biostatistician, I'd like specifics: which stopping methods does the clinical-trial-protocol skill in Anthropic's life-sciences repository prescribe for planned interim analyses?**

Each purpose gets its own method in section 9.4.6. For efficacy, the skill specifies a group sequential design with O'Brien-Fleming or Lan-DeMets alpha spending, which distributes the type I error across the looks so that overall alpha is maintained at 0.05. For futility, it uses a conditional power approach and stops if conditional power falls below a threshold, with 20% given as an example. For safety, the data and safety monitoring board (DSMB) reviews unblinded data, and no formal boundary applies.

Inference accounts for the repeated looks. Confidence intervals and p-values are adjusted for multiple looks, and estimates are adjusted for early stopping bias if applicable.